**Why an added credential path needs an `Edit` rule in Claude Code**

Claude's own file edits are not bound by the sandbox's `denyWrite` list, which applies to sandboxed commands. For that reason, the Claude Code HIPAA settings example pairs each newly added credential path with an `Edit` rule. The instruction is part of a wider edit that covers an organization's other shells, `PATH` directories and secrets, which are added to `sandbox.credentials`, `sandbox.filesystem.denyWrite` and the `Read` and `Edit` rules in `permissions.deny`.